Three companies ran a joint test: Hana's identity provider (IdP), a partner's Model Context Protocol (MCP) client, and a third firm's authorization server, each built independently. The flow completed only after a workaround for something the IdP couldn't do. Hana wants other implementers to learn from the result.

The MCP Authorization Interest Group takes extension interoperability reports for this purpose. They record the results of pairing independent implementations of the ext-auth extensions (github.com/modelcontextprotocol/ext-auth) end to end. One example is an IdP, a client, and an authorization server running through the Enterprise-Managed Authorization ID-JAG exchange. Such reports include IdP capability gaps, workarounds, and input for conformance scenarios. Hana opens a thread for this deployment pairing in the `#auth-ig` Discord channel and describes the gap and the workaround there.